**Telling which Claude Code app sent a gateway request**

Tomás runs the proxy that sits between his company's developers and the model provider, known as an LLM gateway. His manager wants to know which Claude Code apps the traffic comes from, and so far Tomás has answered by sending out a survey.

The requests themselves now say. Claude Code 2.1.346 (December 11, 2026) added `cc_entrypoint`, the name of the Claude Code app in use, to `metadata.user_id` in requests sent through an LLM gateway. Tomás can read that value at the gateway and group requests by it, for everyone on 2.1.346 or later.

If he would rather not receive the value, for example because his own parser expects the earlier contents of `metadata.user_id`, one environment variable leaves it out:

```bash
export CLAUDE_CODE_ATTRIBUTION_HEADER=0
```

Requests from a machine with that setting carry no `cc_entrypoint`.